Diego maintains a Claude Code plugin for game developers. It goes well with a small companion plugin for asset naming, so his README tells people to install both. Most never do, and some studios don't want the companion at all, so he is reluctant to force it on them.

A field in the plugin manifest fits this. Claude Code 2.1.331 (November 23, 2026) added `optionalDependencies` to plugin manifests. Plugins listed there install together with the plugin that lists them, and each can be disabled or uninstalled on its own.

If Diego lists the companion under `optionalDependencies` in his plugin's manifest, people who install his plugin get the companion without a second step. A studio that doesn't want it can disable or uninstall just the companion and keep his main plugin.